A hotel group's purchasing officer has five supplier proposals as PDFs, each laid out differently. Her director wants them side by side, with a view on which to pursue.

Anthropic's Claude Cowork product guide shows Claude Cowork comparing options across documents like these. In its example, the user points to a folder of five vendor PDFs and asks for price, implementation timeline, what's included, what's extra, SLAs and references from each. The request also asks for a comparison table as an .xlsx file and a short recommendation on which two to shortlist and why.

The output is a spreadsheet with one row per option and one column per criterion, plus a written rationale. If a supplier never mentions its timeline, the guide says Claude Cowork will note that the proposal was silent on that criterion rather than guessing.